To compare two AI models, a graduate student named Amara asked each one whatever questions came to mind and judged the replies by feel. Her advisor pointed out that the results could not be compared.

What she needs is a benchmark. The Claude Academy course AI Fluency for Scientists (beta) defines it as a standard test for AI models: every model gets the same test, so their scores can be compared. It has three parts.

- Tasks: a fixed set of questions or problems.
- Answers: the correct result for each task, decided in advance.
- A score: the percentage of tasks the model gets right.

Amara would fix her list of questions, write down the correct results before testing, give both models the identical list, and calculate the percentage each got right.